`mentionPatterns` is an array of regular expressions in the `access.json` of the Discord plugin for Claude Code, which lives in anthropics/claude-plugins-official. A message matching any of them counts as a mention of the bot, and the matching is case-insensitive. This matters in channels with `requireMention: true`, where a pattern match triggers the bot just as a structured @mention does. The example pattern matches messages that begin with "hey claude":

```jsonc
"mentionPatterns": ["^hey claude\\b"]
```